If your agentic coding product's prompts encourage handing work off, expect Claude Fable 5.2 to take the invitation readily. The amount of delegation isn't a constant of the model, since it depends on the harness around it and on the tasks involved. Watch spending when delegation is frequent: the subagents that Claude Fable 5.2 delegates to can account for a large part of a session's cost.